**We store transcripts in a database and replay them on each call. Will adopting context editing force us to keep a second, edited copy in step?**

No second copy is needed. Claude API context editing (beta, header `context-management-2025-06-27`) runs on the server: the API edits the context before the prompt reaches Claude. Your application holds on to the complete, unmodified conversation history, and nothing has to be synchronized with the edited version that Claude receives.

That applies to both server-side strategies, tool result clearing (`clear_tool_uses_20250919`) and thinking block clearing (`clear_thinking_20251015`). You enable them through the `context_management` parameter and leave the stored transcript as it is. Context editing is available on all supported Claude models, including `claude-opus-5-6`, `claude-sonnet-5-6` and `claude-haiku-5-5`.